**How do I make the Claude SDK thread helper carry on from just the compaction summary, not the full history?**

You start the new thread yourself. This applies to message threads (beta) with compaction at a token threshold, available on the Claude API, Claude Platform on AWS, and Claude in Microsoft Foundry.

1. Find the `compaction` block in the response and confirm that its `content` is not `null`.
2. Take the helper's params (`thread.params` in Python), which hold the fields and conversation for starting a thread.
3. Set `messages` to an `assistant` message whose only content is that block, and start the new thread.

Check `stop_reason` as well. When it is `"refusal"`, the helper takes back the messages you passed to that call, so your next request must include them again.